The customer's bucket outlasts their user profile. When a platform on Claude Platform deletes the profile of an Enterprise Frontier Safeguards (EFS) customer, archiving the linked workspace detaches the bucket, but the platform has the customer keep it, together with any key and Anthropic's access to both. Removal of that access should be preceded by the platform talking to its Anthropic account team.